**Scope of Anthropic's inbound address list**

Anthropic's inbound addresses are `160.79.104.0/23` and `153.61.224.0/22` (IPv4) and `2607:6bc0::/48` (IPv6). Networks connect to them to reach the Claude API, Claude Console and claude.ai, Team and Enterprise plans included, so a network that restricts outgoing traffic should allow them. Two limits apply. Claude Console and claude.ai also load resources from other hosts outside these ranges, and API requests on Claude Platform on AWS or Claude Models on Google Cloud (Anthropic managed) go to the cloud provider's endpoint.